**Nothing in my hex dump looks like a watermark**

*Curiosity got me: I opened a Claude API response in a hex viewer hoping to spot the watermark bytes, maybe with our org ID in them. Saw only the normal text. Where is it hiding?*

There are no extra bytes of that kind to find. Anthropic's text watermark, which text generated by supported Claude models carries, adds no hidden characters and no tokens to the output. A response that shows only ordinary text is what you should expect.

Your organization ID isn't in there either. The watermark holds no information about you or your organization. For background on it, read Anthropic's article "How Claude's text watermark works" at https://www.anthropic.com/news/claude-text-watermark.